**I pulled a member's effective limit and it has a `spend_limit_id` on it. How do I look at the row behind that ID?**

Call `GET /v1/organizations/spend_limits/{spend_limit_id}` in the Spend Limits API. It returns the one configured spend limit with that ID, which is how you inspect whatever row a `spend_limit_id` field pointed to. This API serves Claude Enterprise organizations only, not Claude Platform (Claude Console) organizations, and the call needs an Enterprise Admin API key carrying the `read:spend_limits` scope. With the Python SDK:

```python
client = anthropic.Anthropic()

spend_limit = client.beta.organization.spend_limits.retrieve(
    "spl_01AbCdEfGhIjKlMnOpQrSt"
)

amount = spend_limit.amount or "none"
print(f"id: {spend_limit.id}")
print(f"amount: {amount}")
```

A `null` amount on a configured row only tells you that no numeric limit is set there. The member's effective row shows whether they are unlimited or restricted to included usage.